**`scripts/reference-data.js` and the reference layer**

`scripts/reference-data.js` is the loader for public reference data in the fraud-detection skill of Anthropic's anthropics/healthcare repository. It reads NCCI/MUE, LEIE, PFS and enrollment data from `$CLAUDE_HEALTHCARE_DATA/fraud-detection/data-cache/reference/`. That directory is filled by `scripts/fetch-reference.js`, and its contents are versioned by date-of-service quarter, such as `2026q3`.

```bash
node "${CLAUDE_PLUGIN_ROOT}/skills/fraud-detection/scripts/fetch-reference.js" 2026q3
```